**Which idle stop reasons mean "keep listening" and which mean "leave the loop"? I just want the short list.**

A `session.status_idle` event in Claude Managed Agents carries one of four `stop_reason.type` values, and only one keeps your stream loop going:

- `requires_action`: stay in the loop. The agent is waiting for a tool confirmation or custom tool result from you.
- `end_turn`: exit. The turn completed normally.
- `retries_exhausted`: exit. This is a terminal failure.
- `budget_reached`: exit, unless you intend to change or remove the session's `budget`, which is the only way to resume it.

One caveat applies to self-hosted sandboxes. A `requires_action` idle with no pending call to answer means the worker failed its work item, so surface that problem instead of waiting forever.